**Q: I'm new to pipeline tracking. What's the idea behind crm-autopilot's next-step queue?**

The queue rests on one principle in the crm-autopilot skill of Anthropic's small-business plugin: every open deal needs an owner, a next action, and a date. The skill says deals missing any of the three are the ones that quietly die, and that surfacing them is most of the value of a standing run, its scheduled CRM sweep. Its example looks like this:

```
No next step set — these are the ones that go quiet:
  Fairmount Commercial   USD 9,400   last activity Jul 11
  Delta Park             USD 22,000  last activity Jul 19
```

The guide notes that the business owner can fix both of these in a minute.